**One lookup function for two kinds of name**

Several teams at a publishing house send requests through a small gateway that Amara built. Some teams write a full model identifier in their settings, while others write an alias, an alternative name that resolves to a model ID. Amara has started sketching two code paths, one for each kind of name, to fetch model details.

She needs only one. The Get a Model endpoint of the Claude Models API, `GET /v1/models/{model_id}`, takes a single path parameter, `model_id`. It is a string, and it can be either a model identifier or an alias. Whichever name a team supplies goes into the same place in the URL:

```bash
curl https://api.anthropic.com/v1/models/$MODEL_ID \
    -H 'anthropic-version: 2026-10-21' \
    -H "Authorization: Bearer $ANTHROPIC_API_KEY"
```

An identifier such as `claude-opus-5-5` and an alias are both valid values for `$MODEL_ID`.